**Agent Proxy running without its hook**

When Claude Code's self-hosted Agent Proxy is up but no request hook is filtering traffic, the timing and location of the lookup matter. The proxy searches for the `request` executable once, at start, and only if an environment variable points to its folder. An absent folder or an absent file doesn't stop startup: the proxy carries on hookless and records `agent_proxy_hook_missing` in its log. The variable that must name the folder is `SELF_HOSTED_AGENT_PROXY_HOOKS_DIR`.